A feature flag controls whether a fitness-coaching app lists backup models in its requests. On the day the team flips it, conversations already under way start failing with a 400, while new ones work.

Those conversations are message threads, a Messages API beta (header `message-threads-2026-08-12` on every request) in which the server stores earlier turns. On the Claude API, the server-side `fallbacks` field has to appear on every request of a thread or on none. Adding it to a thread that began without it, or dropping it from one that had it, returns `thread_fingerprint_mismatch`. Only the field's presence is locked, and its value may change from one request to the next.

Read the flag once, when the `"thread": {"type": "create"}` request goes out, and keep that choice for the thread's life. To switch an ongoing conversation, send it in full as a new create request.